Two developers at a small language school disagree over a pull request. One has put the sign-in handling and the decoding of Zoom's encrypted app information into browser code because it was quicker. The other thinks both belong on their server.

The partner-built Zoom plugin for Claude, in Anthropic's knowledge-work-plugins repository, sides with the second developer. Under Security and Identity, its Contact Center Architecture and Lifecycle document says: "Keep OAuth and app context decryption on backend where possible." OAuth is the authorization flow, and app context decryption is the decoding step they are arguing about.

The recommendation carries the condition "where possible." The school already runs a backend that can do this work, so the condition is met. They move both OAuth and app context decryption out of the frontend of their Zoom Contact Center integration and onto the server.